`BetaClaudeTagSlackChannelIdentifiers` and `BetaClaudeTagSlackWorkspaceIdentifiers` are objects in the beta Claude Tag API that hold the identifiers Slack shows for a channel and for a workspace. These values are Slack's own and are not identifiers of the API. The workspace object has a `workspace_id` field, a string starting with `T`:

```json
{"workspace_id": "T0123ABCD"}
```